**Q: Any documentation-writing example in plugin-dev's agent generation template?**

The third example in the AI-Assisted Agent Generation Template (plugin-dev plugin, agent-development skill, anthropics/claude-plugins-official) is a documentation agent. The sample request reads:

```
Build an agent that writes and updates API documentation. It should analyze code and generate clear, comprehensive docs.
```

The template describes the result as an agent file with the identifier `api-docs-writer`. That file has a prose-style trigger description, and its body carries a "When to invoke" section covering two situations: proactive doc generation after new API surface appears, and explicit requests for docs. The template summarizes this result in a sentence and does not print the JSON for it.